**What spreads to other agents when a multiagent session is tightened**

In a Claude Managed Agents (beta) session with several agents, a session tools update affects the other agents only in part. It cannot switch off another agent's `bash` or move one of its tools to `always_ask`. Those changes take an update to each agent followed by a fresh session. Web restrictions do carry over, and every other agent picks them up at its next turn. The settings that spread are the `allowed_domains` and `blocked_domains` lists placed on the web tools of the agent that the session runs.